**Q: Any hard numbers on how much fine-tuning improves Claude 3 Haiku?**

Anthropic reported results from one experiment of its own in the July 10, 2024 announcement of fine-tuning in Amazon Bedrock. It fine-tuned Claude 3 Haiku to moderate online comments on internet forums, a job that included identifying insults, threats and explicit content. Classification accuracy rose from 81.5% to 99.6% after fine-tuning. Tokens per query fell by 85%. Both figures are Anthropic's measurements for that comment moderation task.